**Kickoff meeting transcript: who does what for EFS storage on Amazon S3**

**Priya (project lead):** Are we even allowed to use customer-owned storage yet? I mean the Enterprise Frontier Safeguards feature that keeps a workspace's Sealed Safety Data in our own S3 bucket.

**Tomas (engineer):** I looked at the Programs page in the Claude Console, https://platform.claude.com/settings/programs. EFS shows up there with a **Configure** button, which is how an organization knows it has access.

**Priya:** What terms cover it?

**Tomas:** It's a beta, available under our agreement with Anthropic. That means documents such as the Internal use only terms, the Commercial Terms of Service at https://www.anthropic.com/legal/commercial-terms, and the Service Specific Terms at https://www.anthropic.com/legal/service-specific-terms.

**Priya:** You wanted to automate everything. Can you?

**Tomas:** Nearly. There are two routes, the Console and the Admin API, and the API suits scripting or a large number of workspaces. The setup file is the exception, because it has to be fetched from the Console either way.

**Priya:** Can you fetch it?

**Tomas:** No. Getting the file and connecting the bucket take an Organization Admin in the Claude Console, and that's Mei. My API requests also need an access token scoped `org:admin`, from an account that has the admin role.

**Mei (Organization Admin):** We have one workspace for now, so I'd use the Console. Where do I start?

**Tomas:** The **Connect storage** dialog. It provides the setup file, and it's also what tests the setup. Connecting and testing is the final setup step, after the resources exist in our cloud account. When the test passes, we can use the bucket in the workspace.